An infrastructure engineer was woken at night for a blip that cleared by itself. A week earlier a worse problem woke nobody. He wants to see why each call was made and get the thresholds fixed.

In Anthropic's oncall-kit, the Claude on-call agent's reasoning for every page or no-page decision is recorded in `paging-log.md`, with the exact criteria evaluation. The log therefore covers both the page he received and the one that never came.

`ONBOARD.md` tells him to raise a disputed decision in the channel. Any threshold change goes by pull request to `ONCALL.md`, the kit's policy file for thresholds, routing and escalation.